Seeing the same tool call execute twice, or getting an error from a call that your client had approved, can share one cause in self-hosted Claude Managed Agents on Docker Compose and Kubernetes. A call that was cut off is repeated from its beginning in the replacement sandbox, unless the client approved it, in which case the outcome is an error. Both behaviors come from the 1-hour sandbox limit interrupting the call.